Amazon Bedrock (bedrock-runtime) takes the beta for progress updates in the request body, inside the `anthropic_beta` array. Progress updates are the short notes that Claude writes between tool calls. The body includes these fields:

```json
{
  "anthropic_beta": ["thinking-display-updates-2026-08-18"],
  "thinking": {"type": "adaptive", "display": "updates"}
}
```

Supported models on this platform are Claude Fable 5.2, Mythos 5.2, Fable 5.1, Mythos 5.1, Fable 5, Opus 5.6, Opus 5.5, Sonnet 5.6 and Sonnet 5.5.